**`BetaAnalyticsActor` (Claude API, beta organization Analytics)**

`BetaAnalyticsActor` is a union type in the Claude API's beta organization Analytics reference, meaning that a value of this type has one of several alternative shapes. The union has four members: `BetaAnalyticsReportUserActor`, `BetaAnalyticsServiceAccountActor`, `BetaAnalyticsFederatedActor` and `BetaAnalyticsAPIActor`. The reference writes the definition this way:

```
BetaAnalyticsActor = BetaAnalyticsReportUserActor or BetaAnalyticsServiceAccountActor or BetaAnalyticsFederatedActor or BetaAnalyticsAPIActor
```